**Q: When joining a meeting fails in my embedded Zoom web app, how do I catch the failure and find out what went wrong?**

In Component View, the Promise-based embeddable mode of the Zoom Meeting SDK for Web, wrap `await client.join()` in a try/catch block. The Component View skill in the partner-built Zoom plugin describes two fields on the caught error. `error.reason` contains the error code, such as `WRONG_MEETING_PASSWORD`, and is the field that the skill's example branches on. `error.message` contains the description, which the example logs when the code matches none of its cases.

```javascript
try {
  await client.join({
    // ... options
  });
} catch (error) {
  // error.reason contains error code
  // error.message contains description
  console.error('Join failed:', error.message);
}
```